**Q: `ccr_agent_proxy_provisioning_link_enabled` shows our org owner as actor. Who actually supplied the credential?**

Look at the earlier event. In the Compliance API activity feed, `ccr_agent_proxy_provisioning_link_enabled` records an organization owner enabling a credential that a teammate submitted through an agent proxy provisioning link (a one-time link for submitting a Claude Code agent proxy credential without the owner role). Enabling switches the disabled rule created at submission to enforce, so the credential now takes traffic. The owner performed that step, so the owner is the actor.

The person who supplied the credential is the actor on the prior `ccr_agent_proxy_provisioning_link_submitted` event, which you can filter for:

```
GET /v1/compliance/activities?activity_types[]=ccr_agent_proxy_provisioning_link_submitted
```